Marisol's Claude Code plugin for answering style-guide questions should handle simple prompts without handing work to another agent. She has been reading session logs to confirm that it never does.

A `tool_used` grader in Claude Code plugin evals (`claude plugin eval`) automates that reading. It is a pass/fail check that counts calls to `tool` and passes when the count lies between `min` and `max`. The default for `min` is 1, and `max` is unlimited by default. An optional `input_match` regex narrows the count to calls whose JSON-encoded input matches it.

Asserting that a tool was never called requires both bounds, because `max: 0` alone leaves `min` at 1:

```markdown
---
type: tool_used
tool: Agent
min: 0
max: 0
---
```

For the opposite check, that her skill fired at least once, `type: tool_used` with `tool: Skill` and the default bounds is enough.